**Choosing `groups_claim` for GitHub Actions and Google**

`groups_claim` selects the token claim that a self-hosted Claude Managed Agents server compares with its `roles` entries. For providers with one `issuer_url` across all customers, it has to name a claim whose values only your own callers hold. For GitHub Actions, one such claim is `repository_owner_id`:

```yaml
groups_claim: repository_owner_id
```

For Google, set `groups_claim: sub`, since Google's tokens contain no groups. Don't use `email`, because a personal account can have a company address.